Asynchronous requests submitted to Claude in a batch may run at the same time as one another, and their processing order is not fixed. That concurrency is the reason a shared prompt prefix is only sometimes served from the cache when many requests go out together. The two features involved are the Message Batches API and prompt caching, the Claude Platform feature that reuses prompt prefixes. They are compatible, but a cache hit, meaning a read of an already stored prefix, is best-effort for batch work.